# Troubleshooting: a Claude support chatbot strays from policy

**Applies to:** customer support prompts for the Claude API patterned on Anthropic's Acme Insurance chatbot, which is written in Python and uses Claude Opus 5.6.

**Symptom:** in testing, your chatbot discusses products you don't sell, guesses at company plans or names a rival insurer.

**Check 1: Are the rules written down?** Acme's prompt spells out five guardrails, meaning explicit dos and don'ts. The assistant is to discuss only the insurance types in the listed offerings and to say politely when a requested type isn't provided. It must not speculate about future products or company plans. It must not make promises or enter agreements without authorization, since it gives information and guidance only. Competitors' products and services are not to be mentioned. Compare your failing transcript with this list and add whichever rule is missing.

**Check 2: Are there enough samples?** Static product text should be followed by sample "good" interactions that guide responses. Anthropic's recommendation is at least 4–5.

**Check 3: Do the samples vary?** Acme's five handle five distinct requests: an unavailable product, business hours, car coverage, electric car coverage and the start of a quote. If all of yours describe products, none of them shows how to decline.

**Check 4: Is the rule demonstrated as well as stated?** A sample can put a guardrail into practice. When Acme's sample customer asks, "Hi, do you offer commercial insurance for small businesses?", the assistant answers, "Unfortunately, we don't offer commercial insurance at this time." It goes on to mention car insurance and electric car insurance and asks whether the customer would like to know more about them.

**Fix:** edit the guardrail list or the samples according to which check failed, then rerun the failing conversation.